Which user belongs to a Workspace, and in what role, can be read from the items that the Claude API returns for `GET /v1/organizations/workspaces/{workspace_id}/members`. In a sample successful (200) response, the user `user_01WxYzAbCdEfGhJkMnPqRsTu` appears under `user_id`, the Workspace `wrkspc_01AbCdEfGhJkLmNpQrStUvWx` under `workspace_id`, and the role `workspace_admin` under `workspace_role`. The item is labeled with:

```json
"type": "workspace_member"
```

Such items fill the `data` array of the List Workspace Members response.